Every morning Grace, who leads a small team building an inventory system, pastes the same paragraph into Claude Code: how the project names things and how its code is organized. She keeps the text in a notes app and sometimes forgets it.

The `/init` command replaces this routine. Run once per project, it generates a file called `CLAUDE.md` at the project root that captures the codebase's conventions:

```
/init
```

Claude reads `CLAUDE.md` automatically at the start of every session, so later responses are already tailored to the project without a pasted introduction. It is the single highest-value setup step in Claude Code. Because the command works per project, Grace runs it once in the inventory repository and once more in any other repository where she uses Claude Code.